"Search failed" is the only message a fact-checking browser extension ever shows, whatever went wrong. Its developer wants support staff to see the actual reason when a lookup by `claude-opus-5-6` doesn't complete.

The web search tool on the Messages API gives the reason in `error_code`, inside a `web_search_tool_result_error` object returned within a 200 response. Six values are possible:

| `error_code` | What happened |
|---|---|
| `too_many_requests` | The rate limit was exceeded |
| `invalid_tool_input` | The search query parameter was invalid |
| `max_uses_exceeded` | The maximum number of web search uses was exceeded |
| `query_too_long` | The query is over the maximum length |
| `request_too_large` | The search request is too large, typically from a long domain filter list |
| `unavailable` | An internal error occurred |

The extension can map each code to its own support message. Two point at the tool's settings: `max_uses` for `max_uses_exceeded`, and usually `allowed_domains` or `blocked_domains` for `request_too_large`.